**Q: My plugin has an agent that handles security issues. I seem to recall red being the color for that kind of thing. Am I remembering right, and what do the other colors mean?**

You are. The color guidelines for agents in the create-cowork-plugin component schemas, in Anthropic's anthropics/knowledge-work-plugins repository, assign red to critical and security work, so `color: red` fits that agent. Blue and cyan are both for analysis and review, and the sample `code-reviewer` agent uses `color: blue`. Green marks success-oriented tasks. Yellow signals caution and validation. Magenta covers creative and generation work. The `color` field is required in the agent's YAML frontmatter.